A developer for a catering business wants an assistant to build separate orders for two events in one conversation. Her server keeps a single cart per connection, so items for the wedding land in the office-lunch order.

Explicit state handles in the Model Context Protocol (MCP) fit this case. A handle is an ID that the server mints and returns from a tool. According to SEP-2567 (created 2026-03-11, status Final), a session provides exactly one scope per connection, while explicit IDs provide as many scopes as the model creates, each shared or isolated independently. She exposes `create_basket()`, which can be called once per event, and `add_item(basket_id, ...)`, which names the basket to change. Nothing is lost in the switch: whatever a session can express, one ID created at the start of the conversation can express too. The converse does not hold.